**I have to use raw HTTP in Python to poll Claude Managed Agents events. How do I put a real time limit on each request?**

Enforce it outside the HTTP library. Track `time.monotonic()` in your poll loop, and break or cancel once a single request to `GET /v1/sessions/{id}/events` runs past the time you've allowed.

Two mechanisms work for the cancellation. One is a watchdog thread. The other, if you use async `httpx`, is wrapping the call in `asyncio.wait_for()`.

The extra layer is needed because `requests` and `httpx` timeouts are per-chunk read timeouts that reset on each arriving byte. A slowly trickling response can avoid tripping them indefinitely, so they can't serve as a hard deadline.